Grant writers at a community theatre use a drafting agent built on Claude Managed Agents. Its maintainer has been printing home-made timestamps before and after each call, but they show nothing about what happens while the agent works.

OpenTelemetry tracing for the Claude API covers that gap. A session gets one span (a recorded step) for each Sessions API request and one `anthropic.session.turn` span for each agent turn. Opening a turn shows a span for each model request, a span for each outcome evaluation, and a span for each tool that the API runs. The tool rule has exceptions, listed in the tool span reference, so a tool use may lack a span in those cases.

Managed Agents tracing is available for all models on the Claude API, Claude Platform on AWS, and Claude Models on Google Cloud (Anthropic managed).